**Four `bedrock:` permissions and their scopes**

Four `bedrock:` permissions belong to the AWS identity that a self-hosted Claude Managed Agents server signs with on Amazon Bedrock:

| Permission | Granted on |
| --- | --- |
| `bedrock:InvokeModel` | The models and inference profiles that you use |
| `bedrock:InvokeModelWithResponseStream` | The models and inference profiles that you use |
| `bedrock:ListFoundationModels` | Resource `*` |
| `bedrock:ListInferenceProfiles` | Resource `*` |

With the last two, the server reads Amazon Bedrock's model lists, so that agents can use a model newer than the server's release. Setting `inference.list_models` to `false` skips this.